The FreshBooks connector for Claude gives, in the words of its marketplace listing, "a real-time read on money coming in and going out." Three example requests are named there: a user can ask Claude to compare periods, to flag slow months, or to summarize the business's overall cash position. The figures behind each answer are taken from the user's FreshBooks account.